**I assumed I could reply to an MCP task's question anywhere it runs, including Cowork and scheduled runs. Claude says the question cancelled my task. Why?**

Some places can run an MCP task, a long job that an MCP server runs itself, but can't take your answer. You can't answer a task's question in the **Cowork** option, in Claude Code's cloud scheduled tasks, or in recurring work that you schedule from a chat or from Cowork. When Claude reports that the question cancelled the task, whether in one of those places or in any other session or chat, start the MCP task again from an interactive Claude Code terminal session, where the task can open a dialog for your input.